The system prompts release notes, part of the Claude Platform documentation, include an entry for Claude Haiku 4.5. That entry gives the system prompt that Claude Haiku 4.5 uses on claude.ai and in the Claude apps. Anthropic publishes it, so a developer can read the prompt that the model runs with in those products.